**What happens to my report setup if Claude can't save it inside the report-builder skill's own folder? Is it just lost?**

It shouldn't be. The report-builder skill in Anthropic's small-business plugin anticipates this, because the skill folder is often read-only in an installed runtime, which makes appending to `saved_reports.md` fail. Claude is told not to drop the definition and not to pretend it saved. Instead it writes the definition to `report-definitions.md` in the working directory and tells you exactly where it went and what to do with it. The skill supplies this wording:

> "Saved the definition to report-definitions.md in this folder. Keep that file with your reports — drop it back in the chat next time and I'll rerun this without asking you anything."